A single database column named `assistant_id` holds everything in a vineyard's irrigation planner. Some rows contain the identifier of the reusable assistant and others the identifier of one conversation, and the Go code keeps handing the wrong kind to a call.

Claude Managed Agents has two objects here, and the Anthropic Go SDK gives each its own place under `client.Beta`. The agent is the persistent, versioned configuration. Its lifecycle calls live under `client.Beta.Agents` and take an agent ID: `Update` changes it, `Archive` archives it, and `Versions.ListAutoPaging` iterates over its versions.

The session is a run started from an existing agent. Events, such as a grower's message about tomorrow's watering, are sent with `Send` under `client.Beta.Sessions.Events`, which takes a session ID.

In each of these calls the ID follows `ctx` as a positional argument. Splitting the column in two, one for `agent.ID` and one for `session.ID`, matches that layout.